Before her department starts using an AI assistant with the company's files, IT administrator Priya asks two questions. Could it see folders a junior employee can't? Could it delete or send something without anyone noticing?

PaperOffice answers these in its listing for the PaperOffice plugin in the Claude marketplace, under the words "Safe by design". Claude signs in with OAuth, a standard for authorizing access to an account, and acts only as the user, with that user's existing permissions and workspace rules. A junior employee working through Claude therefore keeps the same access as before.

On the second question, PaperOffice says every tool carries one of three labels: read-only, writing, or deleting and sending. Because of these labels, changes can require the user's confirmation. These are PaperOffice's statements about its own plugin.